Owen supervises a small corporate legal team. A junior attorney tells him that a new dispute is free of conflicts of interest because the intake record says so, and Owen asks whether Claude actually checked.

It did not. The `/matter-intake` skill in the litigation-legal plugin, part of Anthropic's claude-for-legal repository, does not run the conflicts check itself. It records the result, the status, the method and the entities checked. The actual clearance happens in whatever system or judgment the house practice profile declares, meaning the team's own settings in the plugin's CLAUDE.md file.

If the user says "cleared," the skill takes that at face value and captures the metadata. Owen should therefore treat the entry as a record of what the attorney reported, and look at the method and the name of the person who cleared it to follow up.